A restaurant group's lone sysadmin, Fatima, needs to clear Claude's data for one closed location's Slack channel. It is a one-time task, so she would prefer a single terminal command to writing a program.

The Claude API's beta Remove Slack Channel endpoint for Claude Tag works from curl:

```bash
curl https://api.anthropic.com/v1/organizations/claude_tag/slack_channels/$ID \
    -X DELETE \
    -H 'anthropic-version: 2026-10-21' \
    -H 'anthropic-beta: experimental-claude-tag-2026-10-21' \
    -H "Authorization: Bearer $ANTHROPIC_API_KEY"
```

She sets `ID` to the channel's identifier, which starts with `slch_`, and `ANTHROPIC_API_KEY` to her key, which is sent as a bearer token. The `anthropic-version` and `anthropic-beta` headers are both listed as optional, and this command includes them. Before running it, Fatima sets `enabled` to `false` on the channel, since the request is refused with 400 while that value resolves to `true`. The deleted data cannot be restored.